**Claude turned down a request that I know is innocent. Do I have to write my own retry logic to get an answer?**

Writing your own is one option out of three. When the Claude API declines a benign request, which you can recognize by `stop_reason` being `refusal`, the remedy is to send the request to a different model. You can do that with server-side fallback, with client-side fallback, or with code of your own that detects the refusal, sends the request to a second model, and keeps the conversation there. In all three, the retry goes to another model. Server-side fallback never retries certain refusal categories, so turning it on doesn't guarantee an answer for every declined request.